Sources for scope, quality bar and baseline in a preserved-thinking migration come in two groups. The migration request and the repository supply whatever they can answer. Anything they leave open goes to the person who owns the harness, the code that builds Claude API requests. These three items are settled first, before fixing edits that invalidate `thinking` blocks on models such as Claude Mythos 5.2 or Claude Haiku 5.5, and they are stated at the top of the report.